# Code review: a Python pager for service account workspaces

The function under review uses plain HTTP through Python's `requests` library to call List Workspaces For Service Account, a beta organization endpoint of the Claude API. The `token` argument is an OAuth access token with the `org:admin` scope.

```python
def list_workspaces(sa_id, token, limit=250):
    url = f"https://api.anthropic.com/v1/organizations/service_accounts/{sa_id}/workspaces"
    headers = {"Authorization": f"Bearer {token}", "anthropic-version": "2026-10-21"}
    out, page = [], 1
    while True:
        body = requests.get(url, headers=headers, params={"limit": limit, "page": page}).json()
        assert len(body["data"]) <= limit
        out += body["data"]
        if len(body["data"]) < limit:
            return out
        page += 1
```

**Comment 1: `limit=250` is out of range.** The maximum is 100 and the minimum is 1. Leaving `limit` out gives 20 results per page.

**Comment 2: `page` is not a page number.** It takes the opaque cursor from the previous response's `next_page`. Omit it on the first request.

**Comment 3: the loop ends on the wrong signal.** Stop when `next_page` is null instead of counting entries.

**Comment 4: the assertion can fail on a correct response.** With `limit=1`, the first page may hold up to 2 entries, the implicit default-workspace entry plus one explicit membership, so that a pagination cursor can be derived.

**Comment 5: stale cursors are not handled.** A cursor that matches no active membership returns a 400 invalid-request error, and recovery means starting again from the first page.

The revised loop, using the same `url` and `headers`:

```python
out, params = [], {"limit": 100}
while True:
    r = requests.get(url, headers=headers, params=params)
    if r.status_code == 400 and "page" in params:
        out, params = [], {"limit": 100}  # restart from the first page
        continue
    r.raise_for_status()
    body = r.json()
    out += body["data"]
    if body["next_page"] is None:
        return out
    params = {"limit": 100, "page": body["next_page"]}
```

Clearing `out` on restart keeps entries from earlier pages from appearing twice.